**What an MCP client and server say to each other after connecting**

After a connection is established, an MCP client mainly asks an MCP server two things: "What tools do you provide?" and "Run this specific tool with these arguments." The Model Context Protocol (MCP) specification gives each exchange its own message types. Asking for the tools is a `ListToolsRequest`, answered by a `ListToolsResult`. Asking to run a tool is a `CallToolRequest`, answered by a `CallToolResult`. These two pairs are the main types a developer works with.